A backend developer joining a recruiting-tools team is asked to diagram a prototype that turns recorded conversations into suggested questions. His first sketch has one arrow carrying the sound file straight to Claude, and he can't match it to the code.

The prototype follows the Claude Cookbook's Python notebook on Deepgram prerecorded audio (published April 10, 2024), which splits the work between two companies. The audio file goes to Deepgram, a third-party speech-to-text service, which returns a transcript. What goes to Anthropic for analysis is that text transcript, not the audio. The notebook pulls the transcript string out of Deepgram's JSON into `message_text` and makes it the user message for Claude:

```python
formatted_messages = [{"role": "user", "content": message_text}]
```

His corrected diagram has two arrows: audio bytes to Deepgram, then transcript text to the Claude API.